**Test setup** is a check that an Amazon S3 Case bucket for Enterprise Frontier Safeguards (beta) can fail because of its lifecycle rules. The Case bucket is where Anthropic writes Safety Cases, its requests to investigate messages. A bucket that lacks a required rule, or that adds an expiry rule, fails either **Test setup** or a later check. For that reason, don't edit the lifecycle rules directly.